A chess-coaching app has `claude-opus-5-6` query a position-analysis tool many times to build an opening repertoire. The Python loop appends each result and sends the entire conversation again, with nothing trimmed. The developer has started writing a counter to report tokens left on each call.

That counter is unnecessary. Task budgets, a beta Claude API feature, let the server track Claude's advisory token countdown, and a loop that resends the full uncompacted history should omit `remaining`. When left out, it defaults to `total`.

```python
output_config = {
    "task_budget": {"type": "tokens", "total": 64000},
}
betas = ["task-budgets-2026-03-13"]
```

Decrementing `remaining` while also resending full history does harm: the model receives an under-reported budget, the countdown drops faster than it should, and Claude finishes earlier than the budget allows. The field is meant for code that compacts or rewrites the history between requests.